**Q: My prompt has instructions and sample replies all mixed together in one block of text. How do I make it clear to Claude which part is which?**

Use tags, which are labels in angle brackets. They help Claude tell the examples apart from your instructions. Put a pair of `<example>` tags around each example and a pair of `<examples>` tags around the whole set. In a Claude Platform prompt that drafts replies to coffee reviews, it looks like this, with the three dots standing for more examples:

```text
<examples>
<example>
Product: House Espresso, ground
Rating: 3 out of 5
Review: Meh.

Fair enough. Tell me how you brew it and I'll point you at a better bag.
Sam
</example>
...
</examples>
```

Your instructions stay outside the `<examples>` tags.